Scores in a Claude API eval can move for two separate reasons: the model produced a different output, or the scoring function judged an identical output differently. To see whether the second source is present, hand one fixed output to the grader two times. If the two verdicts disagree, the grader adds its own variance to the model's, and that amount should be measured and included in the report. The check is summed up as "deterministic, or with measured variance".